**Q: Which switch controls whether a Claude Code workflow waits out my usage limit, and can I flip it mid-wait?**

It's `autoContinueAtUsageLimit`, which also lets the session itself wait for a reset. A dynamic workflow run pauses only while it's on, alongside other conditions such as a claude.ai subscription without usage-based billing and Claude Code v2.1.271 or later. Turning it off mid-wait ends the wait, and the waiting agents fail.

The Desktop Code tab (v2.1.319 or later) also needs the **Auto-continue when limits reset** checkbox on a session-limit card checked, which is the default. Unchecking it stops Code tab runs from pausing, unless managed settings set `autoContinueAtUsageLimit` to `true`.